The librarian in charge of a university's reference assistant, Ingrid, asks her developer a simple question: which of the assistant's tools only look at its memory, and which ones can change it?

The assistant is a Managed Agents agent on Amazon Bedrock, and the developer inspects it with the Anthropic Terraform provider's `anthropic_beta_bedrock_agent` data source (the provider is in public beta). Its memory toolset, `tools.memory_toolset_20261030`, has seven memory tools in two groups. Three of them read: `memory_list`, `memory_read` and `memory_search`. The other four write: `memory_write`, `memory_str_replace`, `memory_append` and `memory_delete`. Deleting counts among the tools that write.

To answer Ingrid for a given entry in `tools.memory_toolset_20261030.configs`, the developer looks at `name` to find the tool's group, then at the Boolean `enabled` and at `permission_policy` in the same entry.